The MCP Inspector development loop for a Python MCP (Model Context Protocol) server has four steps. The developer changes the server code, restarts the inspector, tests the tools immediately, and verifies the results. The inspector is the browser-based tool built into the Python MCP SDK and is started with this command:

```bash
mcp dev mcp_server.py
```